An administrator at a retail-analytics firm has already let developers sign in from their shells to the firm's self-hosted Claude Managed Agents server. Now analysts want to use the console on that server with their company accounts, and she is about to request a second application from the identity team.

She can reuse what exists. The console on a self-hosted server signs people in through the same identity provider application that was registered for terminal login, the sign-in that developers run with `cma-server-admin login`. That is the native ("public") application with no client secret and the authorization code grant with PKCE, added to the provider's entry under `auth.issuers` in the settings file:

```yaml
login_client_id: 0oa1b2c3d4e5f6g7h8i9
login_scopes: [openid, cma-server.access]
```

Registering that application is not the whole job. The console has its own sign-in setup, which she still has to finish.